Hannah writes Python jobs for a real estate agency. One job has an agent summarize listings into fixed fields and then saves them. Her first draft saved whichever message came last, and she wants to be sure she only stores a good, complete answer.

With structured outputs in the Python Claude Agent SDK, the validated data lives in the `structured_output` field of the result message, which is an instance of `ResultMessage`. The pattern for reading it has three checks, placed inside the `async for` loop over `query()`:

```python
if (
    isinstance(message, ResultMessage)
    and not message.is_error
    and message.structured_output
):
    print(message.structured_output)
```

`ResultMessage` is imported from `claude_agent_sdk`. The `isinstance` test skips all other messages, `not message.is_error` skips error results such as the one produced when validation against her JSON Schema fails within the retry limit, and the final test confirms the data is there before Hannah saves it.